A platform administrator maintains an internal settings screen where analysts choose how Claude reasons about their reports. His draft has two modes: let the model decide, or type in a token allowance. He wants to know whether both work with Claude Sonnet 5.5.

One of them does not. For extended thinking (Claude's reasoning before the final answer), current models such as Claude Sonnet 5.5 accept only `{"type": "adaptive"}` as the thinking type. The legacy manual form, `{"type": "enabled", "budget_tokens": N}`, is refused with a 400 error. Adaptive thinking means that the model decides how much to think per request, and on Claude Sonnet 5.5 it is also the default when `thinking` is omitted.

He can drop the token field and offer an effort selector, passed in the Python SDK as `output_config={"effort": ...}` with `"low"`, `"medium"`, `"high"` (the default), `"xhigh"` or `"max"`.